**A successful request with broken JSON**

Late one evening, Noor's recipe importer crashes while parsing a reply from Claude Opus 5. The API call raised no error, and she had sent a JSON schema in `output_config`, the Claude API feature known as structured outputs. The text simply ends partway through an ingredient.

A schema doesn't guarantee a complete reply. Claude might stop before the JSON is finished, and the Claude API doesn't return an error when a reply gets cut off. The response's `stop_reason` value says why Claude stopped, so Noor's app needs to read it every time, before it uses the JSON. With the Anthropic Python SDK, where `response` comes from `client.messages.create`:

```python
import json

if response.stop_reason == "end_turn":
    text = next(b.text for b in response.content if b.type == "text")
    recipe = json.loads(text)
```

A value of `max_tokens` means the request's limit was reached, and she should retry with a higher one.